"Accuracy is poor across the board" is a click symptom in Anthropic's May 13, 2026 computer use best-practices guide, which covers the Claude 4.6 family and Opus 4.7. The guide's likely causes are screenshots sent above the API's image limits, 4K+ displays that need extreme compression ratios, and a resolution too low to keep critical detail. It suggests pre-downscaling all screenshots to fit the limits and trying 1280x720 as a baseline. If that proves too lossy, the guide points to `compute_max_api_fit`:

```python
import math

# 1568 for 4.6 family, 2576 for Opus 4.7
MAX_LONG_EDGE = 1568

# 1.15MP for 4.6 family, 3.75MP for Opus 4.7
MAX_PIXELS = 1_150_000

def compute_max_api_fit(native_w, native_h):
    """Compute the largest resolution that fits API limits
    while preserving aspect ratio."""
    aspect = native_w / native_h

    # Compute max dimensions from pixel budget
    h_from_pixels = math.sqrt(MAX_PIXELS / aspect)
    w_from_pixels = h_from_pixels * aspect

    # Apply long edge constraint
    if native_w >= native_h:
        w = min(w_from_pixels, MAX_LONG_EDGE)
        h = w / aspect
    else:
        h = min(h_from_pixels, MAX_LONG_EDGE)
        w = h * aspect

    # Never upscale beyond native
    w = min(w, native_w)
    h = min(h, native_h)

    return int(w), int(h)
```